**Assign access and Add place**

**Assign access**, on a Claude Tag connector's page, extends a credential to more Slack locations. It matters for credentials connected from a workspace's or channel's page, which are added only to that place; a workspace's credential does reach every channel within the workspace. To use the credential elsewhere, pick it in the row for each additional place. For a workspace or channel with no row yet, select **Add place**.